Daniel manages laptops for a design agency, a mix that includes Linux machines. Since a firewall cleanup last month, none of them have picked up a new version of Claude Desktop on third-party (3P), although he never turned updating off.

Auto-update needs its own hosts on the perimeter firewall, the corporate network control over what devices can reach. While `disableAutoUpdates` is `false`, Daniel allows three of them:

- `claude.ai` for the update feed
- `api.anthropic.com` for the update feed, including on Linux
- `downloads.claude.ai` for the update binaries

Each is HTTPS on port 443 and can be allowlisted by hostname. One setting changes the picture: with `updateViaUpdatesHost` set to `true`, the app reads the update feed from `releases.claude.com` instead of `api.anthropic.com`, while the binaries still come from `downloads.claude.ai`.